**Q: I'm new to this. Claude Code printed "The account signed in to Claude Design is on hold." What am I supposed to do next?**

Open the link that appears in the message. It takes you to a place where you can view details about the hold or appeal it. The same step applies to three Claude Code messages:

- `This account is on hold and can't sign in`
- `This Claude Design account is on hold`
- `The account signed in to Claude Design is on hold`

Two of the three name Claude Design, and the first refers only to "this account." Whichever one Claude Code shows you, the instruction is the same: follow the link that the message itself provides.